Whenever a device is missing the component versions that Claude Desktop on third-party (3P) needs, the app fetches them over the network. Two components are obtained this way. One is the Claude CLI binary, also described as the agent helper, and the other is the VM workspace bundle. Both come from the same host, `downloads.claude.ai`.